**Can I use the Default Workspace for Enterprise Frontier Safeguards?**

*New to Claude Platform here. Everything we've built so far sits in the Default Workspace, so I'd like to enable EFS for our customers there. Failing that, can I at least switch off Human Review on it?*

Neither change is allowed there. Anthropic refuses a request to turn on Enterprise Frontier Safeguards (EFS) on the Default Workspace, and it also refuses a request to turn off Anthropic Human Review on that workspace.

The fix is to pick a workspace other than the Default Workspace and apply the change to that one. Both changes also need the Compliance API to be on, so confirm that as well before you try again on the other workspace.